# Field notes for Windows administrators: Claude Desktop v3.6556.1

Three managed configuration changes in Claude Desktop v3.6556.1 (2026-10-22) have conditions that matter to anyone who manages Windows devices or shares their settings with other systems.

*Choosing an SSH client.* The beta key `sshClientPath` on Windows began accepting `ssh.exe` from Git for Windows, or another OpenSSH at version 8.5 or newer under Program Files. The key has to come from device management or from the bootstrap server that device management names, and that same origin must also set `sshTransport` to `system-openssh`.

*Variables in read-only folders.* Entries in `allowedWorkspaceFolders` can contain a variable written as `%VAR%`. A read-only entry used to be ignored when its variable was unset or unsupported on a device. The release replaced that with a broader restriction, in which the folder holding the variable becomes read-only.

| Read-only entry | Situation | Result from v3.6556.1 |
| - | - | - |
| `~/Work/%X%/a` | `%X%` is unset or unsupported | `~/Work` is read-only |
| Starts with the variable | The variable is unset or unsupported | Every allowed folder is read-only |
| Uses `%APPDATA%` | macOS or an SSH host | The entry has no effect there |

On an SSH host, any `%VAR%` counts as unsupported. The last row is the exception, which covers a variable that only another operating system sets.

*Relaunching after an install.* The release also changed `disableAutoUpdates`: if a newer version is installed while Claude is open, the app offers to relaunch into it. On Windows this was reported for the MSIX package, alongside macOS and Linux.